**Say someone files an issue on claude-cookbooks claiming a link in a notebook is dead. Does the review-issue command just take their word for it and draft a reply?**

No. Step 3 of `.claude/commands/review-issue.md` in anthropics/claude-cookbooks, "Check for related context", applies when an issue references specific files or notebooks. It tells Claude to read the referenced files to understand the context and to check whether the issue is valid, and its own example is confirming that a broken link actually exists. Claude is also told to look for related issues or pull requests (PRs) that may address the problem. Drafting the response comes afterward, in step 4.